**Q: Since partner teams and customers are both outside engineering, I figured the stakeholder-update skill gives them the same update. Does it?**

It does not; the skill in Anthropic's Product Management plugin structures the two differently. An update for cross-functional partners, such as design, marketing, sales or support, covers what is coming that affects them, what you need from them with deadlines, decisions that impact their team, and areas open for their input. A customer update covers what is new, framed as benefits, then what is coming soon, known issues with workarounds, and how to provide feedback. The customer version also carries an explicit rule of no internal jargon.